Atomic checks are the preferred grading style for evals built on Claude Platform. Each independent property of an output is scored as its own metric, for example `{correct, formatted, concise}`, and not folded into one blended holistic number. Compared with a holistic score, atomic checks are more reproducible, easier to calibrate and diagnostic. When the grader is an LLM judge (a model that scores outputs), a separate judge call for each property is preferred.